Several weeks can pass between submitting and hearing back, so a rollout plan needs room for Anthropic's review. Public records matter too, since the program is aimed at established organizations that Anthropic can verify through them. Both points concern Enterprise Frontier Safeguards (EFS), in beta. On Claude Platform on AWS, Claude Models on Google Cloud (Anthropic managed), and Claude Platform itself, approval is requested at Anthropic's program application site, the Verification Portal.